**`joinMeeting` and `startMeeting`**

`joinMeeting` and `startMeeting` are the two ways into a meeting in the Zoom Meeting SDK for React Native, as described by the Zoom plugin for Claude, a partner-built plugin in anthropics/knowledge-work-plugins. `joinMeeting` is the participant path. `startMeeting` is the host path and is used with a ZAK. The user chooses between them at step four of the recommended flow, and at step five the native Meeting SDK UI and session run.